`matter-intake` is the Referent plugin's skill for running new client and new matter intake in Referent. The plugin, which is aimed at law firms, is listed in the Claude marketplace. Intake through this skill covers a conflicts check, party capture, scope and fee terms, opening the matter, and preparing an engagement letter. That letter is prepared for the lawyer to sign.